**Bedrock shop here. Checklist for tagging Claude requests by customer?**

Amazon Bedrock attributes requests through user profiles, records that each register one end customer, but it has no endpoints for creating them. The steps are:

1. Create the profiles in a Claude API organization or in an organization on Claude Platform on AWS.
2. Link your AWS account to that organization before you send any profile ID.
3. Send the ID as a top-level `user_profile_id` body field, which Bedrock uses instead of the `anthropic-user-profile-id` header.

Two cautions apply. Only some Bedrock models and endpoints take the ID, and elsewhere the field can return a 400. Also, a successful Bedrock response doesn't confirm that the ID matches a profile. The supported models and endpoints are listed at `https://platform.claude.com/docs/en/manage-claude/user-profiles/platforms.md`.